**How long does an eval-based speed search keep going?**

An overnight run testing faster Claude API settings needs a point at which to quit. It quits once nothing in the plan lacks a measurement and the sweep and combinations are finished, or once the latency target is reached, or once the only money or time left is the reserve set aside earlier. A user can also call it off. Reaching the target unattended halts the searching outright, whereas with the user there it prompts a question about going on, and stopping is the recommended answer. These are the four endings of a measured latency search.